The `-v1:0` ending closes the model IDs that Amazon Bedrock (`bedrock-runtime`) uses for Claude models older than the 4.6 generation. The whole pattern opens with `anthropic.` and holds the snapshot date just before that ending:

```text
anthropic.claude-{name}-{major}-{minor}-{YYYYMMDD}-v1:0
```

Filled in for Claude Haiku 4.5, it reads `anthropic.claude-haiku-4-5-20251001-v1:0`. Calling the model takes one more step, which is adding an inference profile prefix such as `global.` or `us.` to the front.